**Pairing session: why a one-shot MCP call needs changes before it becomes a loop**

Two developers are turning a single Python request into a multi-turn agent on Claude Sonnet 5.6. The request uses the MCP connector, the beta Messages API feature that gives Claude the tools of a remote MCP server.

**Ana:** I wrapped the call in a loop and kept `mcp-client-2025-11-20`. What else is there?

**Ravi:** The other team redeploys that server and its tools change. Claude Sonnet 5.6 treats that as a history edit, as do Claude Opus 5.6, Claude Fable 5.2 and Claude Mythos 5.2. The next request can come back as a 400.

**Ana:** How do we hold the tool list still?

**Ravi:** We run on the Claude API, so we send `mcp-client-2026-09-15` instead of the older flag, on each request. Claude Models on Google Cloud (Anthropic managed) has it too. Assistant messages then include `mcp_tool_listing` blocks, and we return those messages untouched.

**Ana:** My display code reads `content[0]`.

**Ravi:** It has to step over the listing blocks. Filter a copy and store the original.

```python
messages.append({"role": "assistant", "content": response.content})
visible = [b for b in response.content if b.type != "mcp_tool_listing"]
```

**Ana:** Could I store `visible` to keep the history tidy?

**Ravi:** No. Later requests must contain those blocks.

**Ana:** Suppose we deploy on some other platform.

**Ravi:** The pinning beta is absent there. We would set `thinking.block_binding.prefix_mismatch_behavior` to `"drop_block"`, which drops the thinking blocks that the tool change affects. It depends on beta `thinking-binding-controls-2026-08-01`, so first we check that the platform offers that beta.